# Design note: a pipeline for Claude for M365 traces and diagnostic logs

**Scope.** This design suits Claude Enterprise organizations and direct-provider deployments on Amazon Bedrock, Google Cloud Vertex AI, Microsoft Foundry, or an LLM gateway that collect telemetry from the Claude add-ins for Excel, PowerPoint, Word, and Outlook.

**Put a self-run collector in front of the backend.** The add-in exports from users' browsers, and managed OTLP ingest endpoints such as Grafana Cloud, designed for server-to-server export, generally leave browser CORS preflights unanswered. An OpenTelemetry Collector that you run, with the `cors` block configured on its OTLP HTTP receiver, takes the exports and forwards them. Because that collector authenticates to the backend, the export headers that reach every signed-in user's browser need no credential.

**Always plan for a log stream.** Whatever its configuration, a custom collector receives the add-in's diagnostic records at `{your_url}/v1/logs` when the add-in logs a warning or an error, even if an administrator-managed settings document has turned traces off. Separate them by the missing `event.name`, which the `office_agent.*` log records for prompts, model calls, and tool calls do carry.

**Map names for joins.** Three attributes hold the same values as span attributes under different names:

| Diagnostic record | Span |
| - | - |
| `session_id` | `session.id` |
| `surface` | `agent.surface` |
| `vendor` | `agent.vendor` |

When recorded, `office.platform` gives the Office platform and `office.host_detail` the Outlook client in Outlook.

**Do not model detail fields as strict enumerations.** The attributes `reason`, `outcome`, `kind`, `attempts`, `count`, and `cap` usually hold a fixed code or a count, but a few hold a short phrase from the add-in's code. For a settings document the add-in could not read, `reason` can quote a value from that document.